Maintaining an open-source library, Hyun-woo Baker runs `/autofix-pr` in Claude Code on a contributor's pull request. It fails, and the message he gets tells him little: he can't tell whether his GitHub sign-in lapsed, his organization's SAML got in the way, or he hit a rate limit.

Claude Code 2.1.273 made `/autofix-pr` more specific in two places. When `gh pr view` fails, it shows gh's own error, covering cases such as sign-in, SAML and rate limits, in place of a generic exit-code line. When GitHub webhook delivery can't be set up for the PR, it says why, for example that there is no linked GitHub account, where it used to give a generic warning. After updating, Hyun-woo runs the same command and reads the actual cause:

```
/autofix-pr
```